A review console at an insurance company shows compliance reviewers one month of an employee's claude.ai chat, newest first. Today the code downloads every message, throws away those outside the month and reverses the list itself.

Both steps can move into the request. The Compliance API's Get chat messages endpoint, for Claude Enterprise organizations, accepts range bounds on `created_at.*` and `updated_at.*`, each with the operators `gt`, `gte`, `lt` and `lte`. It also takes an `order` parameter whose value is `asc` or `desc`.

```bash
curl --fail-with-body -sS -G \
  "https://api.anthropic.com/v1/compliance/apps/chats/$CHAT_ID/messages" \
  -H "x-api-key: $ANTHROPIC_COMPLIANCE_ACCESS_KEY" \
  -H "anthropic-version: 2026-10-21" \
  --data-urlencode "created_at.gte=2026-04-01T00:00:00Z" \
  --data-urlencode "created_at.lt=2026-05-01T00:00:00Z" \
  --data-urlencode "order=desc"
```

This asks for messages created in April 2026 in descending order. Authenticate with a Compliance Access Key holding `read:compliance_user_data`; an Admin API key gets 403 Forbidden.